# Incident review: a contractor regained access after a sign-out

**Setting.** A Claude Enterprise (claude.ai) organization requires single sign-on and uses SCIM provisioning, so its identity provider manages membership.

**What happened.** A contractor's engagement ended early. The on-call engineer first tried to remove the member through the Admin API:

```text
DELETE /v1/organizations/users/{user_id}
```

The request returned 400. The engineer then called the sign-out endpoint, which is in beta, and it returned 200:

```text
POST /v1/organizations/users/{user_id}/sign_out
```

The ticket was closed. Minutes later, the contractor signed in again.

**Why the removal failed.** Member removals return 400 when the identity provider manages membership through SCIM provisioning. Related limits apply to other writes: invite creation returns 400 under automatic provisioning (JIT or SCIM), and role updates return 400 when the provider manages roles (advanced SSO or advanced SCIM provisioning).

**Why the sign-out succeeded.** Signing a member out everywhere works under every single sign-on mode, as do reads.

**Why the contractor got back in.** A sign-out ends the member's sign-in sessions, trusted devices, and OAuth tokens for the organization. It places no block on the account, so the person can sign in again immediately.

**What should have happened.** Keeping a person out takes either removing them or, in an organization that requires single sign-on, disabling their account in the identity provider. Disabling alone might leave already open sessions running, so the order matters:

1. Sign the person out of the identity provider.
2. Sign them out of Claude.
3. Remove them or disable their account. In this organization, API removal returns 400, so the step is done in the identity provider.

**Follow-up.** The runbook now lists these three steps, and a 200 from the sign-out endpoint no longer closes an offboarding ticket.